Department heads at a newspaper group all deny owning the leftover slice of the Claude bill. The developer of the newsroom's admin console can see the unassigned total but wants names next to it.

A Usage and Cost Analytics API report with chat and session tags can answer who has usage with no tag value. Start from the cost request that groups by `tags.claude_apps[cost_code]` and make two changes. Group by `actor` in place of the tag, and add a `claude_apps` filter with an empty value. In a URL, the filter is:

```
tags[claude_apps][cost_code][]=
```

The organization's own tag key replaces `cost_code`, and `claude_apps` stays as written. People on the resulting list haven't necessarily skipped tagging, because some cost has no tag value even for a member who tags all their work. These reports are in beta for eligible Claude Enterprise organizations.